**Design note: hosting the shell for an agent that uses the Claude bash tool**

This note records how a build-and-test agent divides responsibility between Claude and the application when it uses the bash tool, `bash_20250124`.

*Execution.* Claude chooses commands and our service runs them. The bash tool works on the client side: a model response names the command in a `tool_use` block, and we return what it printed in a `tool_result` block. The shell process lives in our environment and belongs to us.

*Session lifetime.* No information about the shell moves between API requests, since the API is stateless. Our service therefore needs its own rules for starting a session, for how long to keep it, and for restarting it. Within a session we hold one bash process open, so a build step sees the directory, variables and files left by the previous step. After a restart we assume the working directory, environment variables and running processes are lost.

*Platform choice.* The tool leaves our options open. It is stable on the Claude API and on Microsoft Foundry. On the AWS side it is stable on Claude Platform on AWS and on Amazon Bedrock, including bedrock-runtime. Claude Models on Google Cloud also has it as stable, in both the Anthropic managed and Google managed forms.

*Data retention status.* The bash tool is eligible for zero data retention (ZDR) as a client-side tool executed in the developer's environment. Covered Models are subject to restrictions, which qualify that eligibility.